A developer at an international nonprofit is planning a Windows app for Zoom board meetings. Some members need spoken translation, one uses sign language, and the help desk wants to assist members from afar. He assumes that one object handles both kinds of interpreting and another handles all remote work.

The Zoom Windows Meeting SDK splits each pair. The Zoom plugin's architecture guide, in Anthropic's knowledge-work-plugins repository, lists four separate getters on the meeting service, `IMeetingService`:

- `GetMeetingInterpretationController()`: language interpretation
- `GetMeetingSignInterpretationController()`: sign language
- `GetMeetingRemoteSupportController()`: remote support
- `GetMeetingRemoteController()`: remote control

The guide's code shows two of them:

```cpp
IMeetingInterpretationController* interpretCtrl = meetingService->GetMeetingInterpretationController();
IMeetingRemoteSupportController* remoteSupportCtrl = meetingService->GetMeetingRemoteSupportController();
```

His plan therefore needs two controllers for interpreting, and he must decide whether the help desk's request means remote support, remote control or both.